One codebase for a sports-recap generator is deployed twice: on Claude Models on Google Cloud (Google managed) and on Microsoft Foundry (hosted on Anthropic). The developer began writing per-cloud rules for which models accept a "spend fewer tokens" setting, then found that one rule covers both. The setting is effort, sent as `output_config.effort`, which balances thoroughness against token efficiency.

Both platforms list effort only for the Messages API, not for Managed Agents, and for the same models: Claude Fable 5.2, 5.1 and 5; Claude Mythos 5.2, 5.1 and 5; Claude Opus 5.6, 5.5, 5, 4.8, 4.7, 4.6 and 4.5; Claude Sonnet 5.6, 5.5, 5 and 4.6; and Claude Haiku 5.5. The shared rule should not be stretched to Microsoft Foundry (hosted on Azure), whose list is shorter.